**Windows containers and the Zoom Meeting SDK: host and UI limits**

Windows containers are a way to run a Zoom Meeting SDK app under Docker, and they come with two conditions. The Docker host must itself be Windows-based. GUI applications, meaning programs with a graphical interface, are supported in these containers but will not display their UI. Both points are stated in the Docker support notes of the Meeting SDK Windows reference, which belongs to the partner-built Zoom plugin in the anthropics/knowledge-work-plugins repository.